**Which plugin versions are clear to promote under scanning**

With content scanning enabled in a Claude Enterprise organization, three scan results let you make a plugin version the served one: never scanned (`content_scan` is `null`), `completed` with `pass`, and `completed` with `warn`. The scan does not keep the plugin from members in any of these, although installation settings must still make it available to them. A scan still running has `status` `processing`; it withholds the plugin while that version is served, and the Plugins API refuses a request to serve the version with `409 scan_pending`.